**The `dd-checklist` Command in Claude for Financial Services**

Claude for Financial Services is Anthropic's GitHub repository anthropics/financial-services. It holds reference agents, skills and data connectors for investment banking, equity research, private equity and wealth management. Its vertical plugins bundle skills, slash commands and data connectors by financial-services vertical. One of them, the private-equity plugin, includes a slash command called `dd-checklist`, which exists to generate a due diligence checklist.

The whole command is one short Markdown file, `plugins/vertical-plugins/private-equity/commands/dd-checklist.md`:

```markdown
---
description: Generate a due diligence checklist
argument-hint: "[company name]"
---

Load the `dd-checklist` skill and generate a comprehensive, sector-tailored due diligence checklist with status tracking.

If a company name is provided, use it. Otherwise ask the user for the target company and deal details.
```

The front matter, the block between the `---` lines, has two fields. `description` states the command's purpose, and `argument-hint` shows that the expected argument is a company name.

Below the front matter are the instructions for Claude. First, Claude is told to load a skill that shares the command's name, `dd-checklist`, and to produce a checklist with three properties: it is comprehensive, it is tailored to the sector, and it tracks status. The second instruction deals with input. A company name supplied with the command is to be used. When none is supplied, Claude is directed to ask the user for both the target company and the deal details.

The repository's README sets limits on its output. It says that nothing in the repository constitutes investment, legal, tax or accounting advice, and that the agents draft analyst work product for review by a qualified professional.